**If the hill-climbing runner gets killed partway, do I have to wipe the round and start over?**

*I assumed a partial run was worthless and was about to delete the round's folder.*

Keep it. The eval runner used in `/claude-api hillclimb` has an idempotent resume at the (case, rep) level, where a case is one eval item and a rep is one repetition of it. Re-launching the same command picks up where the earlier run stopped. This applies in two situations: the runner was stopped when it reached its `timeout`, or it exited and left too few rows in `vN/results.jsonl`, the results file in round N's directory. The fix for both is to run the identical command again.